# Worked example: labeling failures with the Anthropic Rust SDK

A batch job calls the Claude API from Rust and needs a short log label for each failure. The Anthropic Rust SDK supplies two types in the root of the `anthropic` crate. `CallError` comes back from a failed call, and `StreamError` comes back from a stream that fails after it has started. `ErrorCode`, which names specific causes of errors, is in `anthropic::error`.

Every error response from the API matches `CallError::Api(error)`, and match guards narrow it:

```rust
fn label_call(err: &CallError) -> &'static str {
    match err {
        CallError::Api(error)
            if error.error_code() == Some(&ErrorCode::EnforcedSpendLimitReached) => "spend cap",
        CallError::Api(error) if error.kind() == ApiErrorKind::RateLimit => "rate limit",
        CallError::Api(error) if error.is_client_error() => "other 4xx",
        CallError::Api(error) if error.is_server_error() => "5xx",
        CallError::Api(_) => "other error response",
        CallError::Timeout(_) => "client timeout",
        CallError::Connection(_) => "connection failure",
        _ => "other",
    }
}

fn label_stream(err: &StreamError) -> &'static str {
    match err {
        StreamError::Event(_) => "error event",
        StreamError::Timeout(_) => "timeout in mid-stream",
        StreamError::Connection(_) => "connection failure in mid-stream",
        _ => "other",
    }
}
```

Trace a spend-cap response from the Messages API. It is a 429 that carries the spend-cap code, and a 429 is also a 4xx, so all of the first three guards describe it. Rust takes the first arm that matches, and the job logs "spend cap". With the `is_client_error()` arm on top, the log would read "other 4xx".

Some statuses have no `ApiErrorKind` variant. For those, compare `error.status()` in a guard. SDKs built on classes have an equivalent for a status without a class, such as 402: Java compares `statusCode()` on `AnthropicServiceException`, PHP compares `status` on `APIStatusException`, and Ruby compares `status` on `APIStatusError`.